**Q: So the Win/Loss Themes part of the competitive-brief battlecard covers the deals we lose as well as the ones we win, correct?**

Correct. The competitive-brief skill in Anthropic's marketing plugin asks for both sides in that section of the battlecard, its one-page competitor reference for sales and marketing teams. Win/Loss Themes records the common reasons deals are won against the competitor and the common reasons deals are lost to it. A third item looks at the buyers themselves: what types of prospects favor the competitor, and what types favor you. The skill's maintenance guidance separately says to incorporate win/loss feedback from the sales team when keeping the card up to date.